A second-year associate sees a new filing in her case labelled as a dispositive motion, with a due date attached, and she is tempted to start drafting an opposition without opening the document. The label came from the `docket-watcher` managed agent in Anthropic's anthropics/claude-for-legal repository, and its README warns that filing classifications are heuristic. The agent can misclassify a filing. Two examples given are an administrative motion read as a dispositive motion and a stipulation read as a discovery dispute. The error matters because the agent maps filing types to candidate deadlines, so a wrong type can produce a wrong deadline rule. The instruction to reviewers is direct: "Read the filing; do not trust the label." The associate should open the filing and determine its type herself before she relies on the date.